**The plugin-structure skill: scope and neighbors**

Anthropic's GitHub repository anthropics/claude-plugins-official contains plugin-dev, also called the Plugin Development Toolkit, which helps developers build plugins for Claude Code. The toolkit provides seven skills, and plugin-structure is one of them. Its job is to give guidance on Claude Code plugin architecture, directory layout and best practices.

Six subjects make up the skill's scope:

1. The structure and organization of a plugin's directory.
2. Configuration of the `plugin.json` manifest.
3. Organization of components, meaning commands, agents, skills and hooks.
4. Auto-discovery mechanisms.
5. Portable path references with `${CLAUDE_PLUGIN_ROOT}`.
6. File naming conventions.

Two identifiers in that list come up repeatedly in plugin work. According to the skill's README, `plugin.json` is the plugin manifest, and `${CLAUDE_PLUGIN_ROOT}` is what a Claude Code plugin uses for portable path references.

The README also names three skills that plugin-structure works well with. The first is hook-development, which is used for creating plugin hooks. The second is mcp-integration, for integrating MCP (Model Context Protocol) servers, and the README qualifies it with "when available". The third is marketplace-publishing, for publishing plugins, which carries the same "when available" condition. Only hook-development is listed with no such qualifier.